**Measuring code changes per model in Claude Code**

To learn how many lines a given model wrote or deleted through Claude Code, group the OpenTelemetry line-change data by two attributes. Grouping by `model` gives the identifier of the model responsible, such as "claude-sonnet-5". Grouping by `type` splits insertions (`"added"`) from deletions (`"removed"`). Both attributes sit on the metric that rises with each addition or removal of code, `claude_code.lines_of_code.count`.